A backend developer named Tomasz has been asked to point one region at a new storage bucket for his team's use of Claude on Google Cloud's Agent Platform. He worries that sending only that change might wipe the settings for every other region.

It will not. The beta "Update Google-Managed Data Controls" endpoint, in the Claude API's User Profiles Providers group, leaves any control or region omitted from the request exactly as it was. He calls it with POST, substituting the user profile's ID:

```
POST /v1/user_profiles/{user_profile_id}/providers/google/data_controls
```

Through this endpoint he can change the bucket or the encryption key set for a region, or switch a control on or off. Tomasz includes only the region whose bucket is changing, and the remaining regions and controls keep their current values without being resent.